**Claude Desktop restarted itself on a Windows machine but came back on the old version, with "Relaunch to update" showing again. Will it keep retrying?**

Not right away. What you saw is Windows refusing the version switch. The switch is part of the automatic restart that `installedUpdateEnforcementEnabled` turns on in third-party (3P) deployments with `disableAutoUpdates` set, and on Windows it covers `.msix` installs. When Windows refuses, Claude Desktop comes back on the version it had and shows **Relaunch to update** again.

The app doesn't try the switch again by itself until one of two things happens. Either it next starts, such as after someone quits and reopens it, or you install a newer version on the device.